**Reply to a developer: "My tests finished. What goes in the next request?"**

*The question.* "I'm using async tools on the Claude Messages API with `claude-opus-5-6`. I answered `run_tests` (call `toolu_01`) with `status: "running"`, and the model then called `wait` (call `toolu_02`). The job is done. The latest assistant message contains only the wait call, so how can I answer the older one?"

*The reply.* Answer it by ID. A result sent after a call's first result is a late result, and it finds its call through `tool_use_id`. It doesn't have to sit in the `user` message directly after the call, so the outcome for `toolu_01` can go in a new last message, following the `wait` call.

Give each call its own block. For `toolu_02`, a brief "A result arrived." will do. The actual outcome, "227 passed, 1 failed: test_login", belongs to `toolu_01`.

Send the entire conversation with it. The API reads a call's state only from the conversation, and the request keeps every earlier message:

| # | Role | Content |
| --- | --- | --- |
| 1 | `user` | The task |
| 2 | `assistant` | `tool_use` for `run_tests`, ID `toolu_01` |
| 3 | `user` | Result for `toolu_01` with `status: "running"` |
| 4 | `assistant` | Text, and `tool_use` for `wait`, ID `toolu_02` |
| 5 | `user` | Results for `toolu_02` and `toolu_01` |

Declare the same `tools` as in your previous request, including both `run_tests` and the wait tool. The top of the body can read:

```json
{ "model": "claude-opus-5-6", "max_tokens": 16000 }
```

No beta header is needed for async tools. If you switch models, stay on Claude Opus 4.8 or newer; older models return a 400 error for a request that has a late result.